**Q: We run two RAG collections for Claude on Vertex AI. One is all tidy docs in the same template, and the other is a grab bag of different document types. Should both be split the same way?**

They don't have to be, since the choice of chunking strategy (how documents are broken into retrievable pieces for Retrieval Augmented Generation) depends on the use case.

For the templated collection, use structure-based chunking, which splits on headers, paragraphs or sections. It gives the cleanest results when document structure is consistent. For the mixed collection, sentence-based chunking often works well. It splits text into sentences and groups a set number of them into each chunk, optionally with overlap. Test each choice on your own documents and refine it from the results.